**`api_key:`, `auth_token:`, `credentials:`, `config:` are mutually exclusive in Ruby**

`api_key:`, `auth_token:`, `credentials:`, and `config:` can't be combined on `Anthropic::Client.new` in the Anthropic Ruby SDK release for Claude API version `2026-10-21`. Any two raise `ArgumentError`; earlier versions raised only when `credentials:` met `config:`. An argument set to `nil` is treated as not passed. The platform clients keep their own rules.

```ruby
# ArgumentError, "Pass at most one of `api_key:`, `auth_token:`, `credentials:`, or `config:`. Received `api_key:`, `auth_token:`."
Anthropic::Client.new(api_key: api_key, auth_token: auth_token)

# Works
Anthropic::Client.new(api_key: api_key)
```